Groundwork comes first, then a pilot, then scaling, and finally customer evidence: that is the order of a four-part playbook Anthropic offers to life sciences organizations. The parts carry the titles "Lay the foundation," "Launch a pilot," "Scale impact" and "Real results," in that sequence. Together they form The Enterprise AI Transformation Guide for Life Sciences.